# Briefing: versioned tools in the Claude beta Messages API

`BetaToolUnion` is the type that lists what can appear in the `tools` array of Anthropic's beta Messages API. Many of its members carry a numeric version suffix, and several tools exist in more than one version. Four entries have features worth knowing by name.

**Code execution.** `BetaCodeExecutionTool20260120` is the entry for version `code_execution_20260120`. It takes version `code_execution_20250825` and adds REPL state persistence, a feature that applies with programmatic tool calling. When requests reuse the same container, the state of the Python interpreter persists between them, variable bindings being one example.

**Web fetch.** `BetaWebFetchTool20260309` is the web fetch tool with a `use_cache` parameter, which exists for bypassing cached content.

**Browser toolset.** `BetaBrowserToolset20260801` declares the browser tool family in one `tools[]` entry that has no `name`. Any member disabled in `configs` is stripped from the schema of the tool that the model is served.

**Computer toolset.** `BetaComputerToolset20260801` follows the same pattern for the computer tool family: one nameless entry, with disabled members removed from the served schema. Nothing is disabled by default, so zoom is on along with every other member. The entry is limited to `type`, `configs` and `cache_control`. A developer used to the single-tool options `display_number` and `enable_zoom` will not find them here, because they are not fields of a toolset entry. The control for zoom is `configs.zoom.enabled`.